Picture a team that has audited its Claude prompt for timestamps and random IDs, found none, and still sees fewer cache hits than expected. The routing deserves a look. If a web backend and a background worker send the same prefix through different workspaces, neither can read what the other wrote. On Microsoft Foundry, Claude Platform on AWS and the Claude API, that is the designed behavior, because prompt caches there are isolated per workspace.